Plan files in Claude Code received names based on the user's prompt starting in version 2.1.111, replacing names made of purely random words. An example is `fix-auth-race-snug-otter.md`. That version also began suggesting the closest matching subcommand when `claude <word>` is invoked with a near-miss typo, so `claude udpate` produces "Did you mean `claude update`?".